# Worked example: one large cached request on Claude Fable 5.2

A developer asks Claude Fable 5.2 questions about a large codebase through the Messages API. Each request reads 600,000 tokens of source code from the prompt cache, adds 50,000 uncached input tokens, and produces 10,000 output tokens.

**Does it fit?** Claude Fable 5.2 has a 1M token context window by default and allows up to 128k output tokens per request. The 650,000 tokens of input and 10,000 tokens of output are inside both limits. Claude Mythos 5.2 has identical limits.

**What does it cost?** The table applies each model's rates per million tokens and leaves out the earlier cost of writing the cache.

| Part | Tokens | Claude Fable 5.2 | Claude Fable 5.1 |
|---|---|---|---|
| Cache reads | 600,000 | $0.20 rate: $0.12 | $0.25 rate: $0.15 |
| Input | 50,000 | $8 rate: $0.40 | $10 rate: $0.50 |
| Output | 10,000 | $40 rate: $0.40 | $50 rate: $0.50 |
| Total (USD) | | $0.92 | $1.15 |

Claude Mythos 5.2 is priced like Claude Fable 5.2, and Claude Mythos 5.1 like Claude Fable 5.1.

**How deeply will the model think?** The request sets no effort, so Claude Fable 5.2 uses `high`, the default it shares with Claude Fable 5.1. The effort parameter governs thinking depth, and the developer can choose any of the five levels.

**Which service options apply?** Priority Tier is ruled out, because it supports neither Claude Fable 5.2 nor Claude Mythos 5.2. Fast mode is supported for both models in Messages API requests, and the developer needs to check that the chosen platform offers it for this model.